**Will Claude Desktop restart while someone is presenting from it?**

*If I set `autoUpdaterIdleRestartHours`, surely a person showing Claude on a projector counts as active?*

Not by that alone. For this Claude Desktop key (since version 18.57950.0), which limits how long a Claude window in front can hold back a downloaded update, idle means 10 minutes without input. Reading the screen or presenting it without touching anything still counts as idle.

Users do get warning: a notification appears a minute before the restart. Three things postpone the restart: input from the user, tasks on the device, and unsaved work.